# Forum answer: "My EKS pod already has a token file. Why add another for Claude?"

**Question.** My ServiceAccount `inference-worker` in namespace `inference` carries the annotation `eks.amazonaws.com/role-arn: arn:aws:iam::123456789012:role/inference-worker`, and my pods have `AWS_WEB_IDENTITY_TOKEN_FILE` set. Can I point the Anthropic SDK at that file for Workload Identity Federation (WIF) with the Claude API?

**Answer.** No, that token was issued for a different recipient. When the EKS pod identity webhook sees the `eks.amazonaws.com/role-arn` annotation, it projects a token by itself and publishes the path in `AWS_WEB_IDENTITY_TOKEN_FILE`. This is the IAM roles for service accounts (IRSA) token. Its audience claim is `aud: sts.amazonaws.com`, and it exists for assuming the AWS role and calling AWS APIs.

The exchange with Anthropic takes a token whose audience is `https://api.anthropic.com`. The webhook does not create that one, so the Pod spec must declare it. Add a projected volume under `spec`:

```yaml
volumes:
  - name: anthropic-token
    projected:
      sources:
        - serviceAccountToken:
            audience: https://api.anthropic.com
            expirationSeconds: 600
            path: token
```

Then mount it read-only in the container at a dedicated location, and expose the resulting file:

```yaml
env:
  - name: ANTHROPIC_IDENTITY_TOKEN_FILE
    value: /var/run/secrets/anthropic.com/token
volumeMounts:
  - name: anthropic-token
    mountPath: /var/run/secrets/anthropic.com
    readOnly: true
```

The volume mounts at `/var/run/secrets/anthropic.com` and the projection writes a file named `token`, so the full path is `/var/run/secrets/anthropic.com/token`. After the change, the pod holds two tokens: the IRSA one keeps serving AWS calls, and the Anthropic SDK gets its identity token from the new file and handles the exchange and refresh.